Omar writes C# software for a chemistry lab and needs to call a camera vendor's library that is written in native code. He remembers seeing interop advice while working with the Zoom Video SDK for Windows.

The video-sdk/windows skill in the partner-built Zoom plugin for Claude (anthropics/knowledge-work-plugins) points to a guide, `examples/dotnet-winforms/README.md`, with 8 C++/CLI wrapper patterns for native-to-.NET interop. The skill presents them as applying to any native library:

1. Basic wrapper structure covers project setup and class layout.
2. Opaque `void*` pointers hide native types.
3. `gcroot` callbacks carry native-to-managed events.
4. A destructor and finalizer (`IDisposable`) handle cleanup.
5. String conversion moves between `String^` and `wstring`/`string`.
6. Array and buffer conversion uses `pin_ptr` and `Marshal::Copy`.
7. Thread marshaling dispatches from a native thread to the UI thread.
8. `LockBits` gives fast image conversion.

The guide also includes a troubleshooting part on common wrapper errors.